# Design note: why a modern MCP Inspector test server has no `update_resource` tool

The MCP Inspector repository ships composable test servers, each started from a JSON config. One of them, `test-servers/configs/subscriptions-modern-http.json`, lacks a tool that its legacy counterpart includes: `update_resource`. The omission is deliberate and follows from how the 2026-07-28 revision of the Model Context Protocol treats connections.

**Background.** The Inspector calls connections on the 2026-07-28 revision modern and earlier ones legacy. A modern connection has no session and operates per request. No session id exists, the client SDK never sends the server an HTTP `DELETE`, and disconnecting is a purely local act.

**Constraint.** A stateless modern handler that is constructed for each request cannot keep state from one call to the next. Consider what a mutation tool would do under such a handler:

1. A `tools/call` for `update_resource` arrives, and a server instance is constructed to handle it.
2. The tool changes the resource on that instance.
3. The instance is thrown away.
4. The next read is handled by a newly constructed instance, where the change is invisible.

**Decision.** The modern subscriptions config leaves `update_resource` out, because any update it made would land on a throwaway instance.

**Consequence for your own test servers.** If your modern test server builds a stateless handler per request, a write followed by a read will not show the write. A test that mutates something in one call and checks it in a later call cannot depend on state held in that handler.